**Describe the target before showing the screen**

"Open the File menu" should reach Claude ahead of the picture of the desktop it refers to. Having the target description in place before the image is processed makes clicks more accurate for Claude models doing computer use, including Claude Opus 5.5. For a developer calling the Claude API with the computer use tool, this comes down to the order of items in the user turn's `content` array: instruction text in front, screenshot image behind it.